**`app.callServerTool` for heavy assets**

`app.callServerTool` is the call an MCP app widget (an interactive UI rendered inline in chat) uses after mounting to fetch heavy assets from a separate server tool. The payload-budgeting reference of Anthropic's `build-mcp-app` skill, in the mcp-server-dev plugin, recommends this route for geometry, image bytes or any blob that the widget needs and Claude does not, keeping such data out of the tool result. Its example requests a tool named `get-topojson`:

```js
const topo = await app.callServerTool({ name: "get-topojson", arguments: { level } });
```